**Practice exercise: reading an Anthropic federation rule for GitHub Actions**

In Workload Identity Federation (WIF), a federation rule decides which GitHub Actions runs may exchange their GitHub identity token for a short-lived Claude API access token. Study this rule, then answer the questions.

```json
{
  "name": "gha-main",
  "issuer_id": "fdis_...",
  "match": {
    "subject_prefix": "repo:your-org/your-repo:ref:refs/heads/main",
    "audience": "https://api.anthropic.com",
    "claims": {
      "repository_owner": "your-org"
    }
  },
  "target": {
    "type": "service_account",
    "service_account_id": "svac_..."
  },
  "workspace_id": "wrkspc_...",
  "oauth_scope": "workspace:developer",
  "token_lifetime_seconds": 600
}
```

1. Which runs is the rule written to trust?
2. Is `sub` the only claim that a rule can examine?
3. A colleague proposes `repo:your-org/your-repo:*` as the prefix "to be safe for later". Should you accept?
4. Suppose the one rule must cover both branch pushes and environment-gated deployments from this repository. What changes?

**Answers**

1. Runs on the main branch of `your-org/your-repo`. The rule targets a service account, with scope `workspace:developer` and a token lifetime of 600 seconds.
2. No. A rule matches `sub` together with other claims, such as `repository_owner` (used above) and `ref`.
3. No. A rule should match only the runs you mean to trust and stay as specific as the workload permits. The wildcard form is reserved for a rule that must match multiple event types from the same repository.
4. This is the case that justifies the looser prefix, because the end of `sub` differs among `ref:...`, `environment:...` and `pull_request` events. Set `subject_prefix` to `repo:your-org/your-repo:*` and pair it with a `claims.ref` constraint.